The computer use and browser use toolsets are the exception to image downscaling on the Claude API. Screenshots and zoom images that an application returns to them as `tool_result` content are not shrunk to fit. If such an image exceeds the model's long-edge limit or its limit on visual tokens (28×28-pixel patches), the API rejects it with a validation error. The application must resize these images itself before returning them.